**Got a 400 asking for yesterday's user activity from the Claude Enterprise Analytics API. Bug?**

Most likely that day hasn't been published yet. When you ask an engagement or adoption endpoint (user activity, summaries, projects, skills, connectors) for a date that isn't available, it answers with a 400 error, and the error names the most recent day that is available. Have your job read that response instead of trusting the clock. A day typically lands by about 13:00–13:30 UTC the following day, but upstream data pipelines sometimes run late, and exact freshness differs from query to query. If the data is still missing well beyond that typical lag, the usual cause is a pipeline failure on Anthropic's side. Contact support if the gap persists.